**`session.usage` and the other budget signals**

`session.usage` gives a snapshot of a Claude Managed Agents session's cumulative usage and tracked list cost. Three more events relate to budgets. `session.status_idle` is emitted when reaching the budget cap pauses the session. `session.thread_status_idle` comes from the primary thread at that pause, and this holds even in a single-agent session. `session.updated` reports a budget removal by carrying `budget: null`.